`/rewind` followed by `/compact` recovers a Claude Code session stuck on an LLM gateway's context limit. Run `/rewind`, select the prompt that first returned the error, and restore the conversation. Clear the input and run `/compact`, and if that also fails, rewind further. The steps are needed when the gateway enforces a smaller context than the model's native window and rewrites the upstream error into its own `400`, such as `prompt token count of N exceeds the limit of M`. Claude Code skips its automatic compact and retry when it doesn't recognize that wording as a too-long error.